Five times the context and twice the output is the size gain from Claude Haiku 4.5 to Claude Haiku 5.5. In numbers, 200k tokens of context becomes 1M, while 64k tokens of output becomes 128k. A developer who plans to fill that extra room with very large prompts should budget for higher prices on them. The billing rule that covers those prompts is called long context pricing.